`poll-and-trigger` is a job in `issue-poller.yml`, a GitHub Actions workflow in Anthropic's archived riv2025-long-horizon-coding-agent-demo repository. LEARNINGS.md found that it correctly reads `AUTHORIZED_APPROVERS` from a repository variable:

```yaml
${{ vars.AUTHORIZED_APPROVERS }}
```

The value is a comma-separated list of GitHub usernames, such as `githubuser1,githubuser2`. The label names `agent-building`, `agent-complete` and `tests-failed` are hardcoded strings, but LEARNINGS.md describes them as intentional constants and not deployment-specific values.